**Is the HIPAA configuration available for Claude Code sessions routed through a gateway?**

I'm reading up on how LLM gateways affect Claude Code features. I had assumed a gateway only changes where requests go, so eligibility for the HIPAA configuration would stay the same. Is that right?

No. Any Claude Code session that goes through an LLM gateway is ineligible for the HIPAA configuration. Eligibility depends on how developers sign in and connect: certain sign-in and connection methods qualify, and connecting through a gateway isn't among them. The rule covers sessions that go through a gateway in general, so changing which API format the gateway exposes doesn't get around it.